**What defaults do the commands assume when responding to a leaked token on a Claude Enterprise MCP tunnel? We run a mix of deployment tools.**

Unless a step says otherwise, four rules apply:

- **Helm:** commands use `values.yaml` and the name `mcp-tunnel`.
- **Docker Compose:** commands run in the install's deployment directory.
- **Argo CD or `kubectl apply`, including Kustomize:** follow the Helm instructions wherever your tool has none of its own.
- **An install with another install name:** put that name in place of `mcp-tunnel` in each of its steps and commands, including those on linked pages.

With mixed tooling, apply the rule that matches each install as you work on it.